**One terminal, several Claude tools, the same extra headers**

A developer sets up a gateway header for the `ant` CLI, then starts Claude Code in that terminal and runs a script built on the SDK. All three can end up sending the header. This happens when `ANTHROPIC_CUSTOM_HEADERS`, the environment variable for adding HTTP headers to Claude API requests, was exported: any program in the terminal that reads the variable picks up its contents.